No person and no AI agent on a mixed team should be left without a specified job or without suitable tools for doing it. Claude Academy lists this among the key takeaways for human-agent teams in its course "Building Effective Human-Agent Teams," phrased as every human and agent getting a defined role with the right tools for the job.